"Delete my account and send me my data first" arrives as one message but invokes two data subject rights: portability, meaning the person's data in machine-readable form, and deletion, meaning its removal subject to exemptions. When classifying a combined message like this, Claude is instructed to treat it as a pair of linked requests. That guidance comes from dsar-response, a skill in the privacy-legal plugin of Anthropic's claude-for-legal repository.